Keep it, patch it or start over? A product manager for a Claude-powered car-wash booking bot asks this about the old test set, whose questions seem realistic but whose scores come from one person's gut feeling.

The set is an existing eval: inputs, a runner and a grading method for a Claude app. The answer depends on an audit of its cases, runner and grader, together with the app owner's trust:

- If the audit and the owner both trust it, it becomes the starting point and its grading is reused.
- If the trust is partial, with fine inputs but unreliable grading, the inputs stay and the grading is rebuilt.
- If it isn't trusted, it is one input source among several, alongside logs, tickets and hand-written examples.

Provided the owner confirms that the questions still represent real traffic, the booking bot fits the middle case.